# Code review: a Security posture poller

The pseudocode under review polls the Claude Compliance API Activity Feed for Security posture activities and stores them for a security information and event management (SIEM) system.

```text
cursor = load_saved_cursor()
page = GET /v1/compliance/activities?activity_types[]=org_security_control_attestation_updated&order=asc&after_id={cursor}
for activity in page.data:
  store(activity)
save_cursor(page.last_id)
```

**Blocking: it only moves forward.** Security posture activities can become queryable after the feed's usual 1-minute indexing lag, with a past `created_at`. A cursor carried between runs skips them permanently. Start each run fresh and re-read the last 4 hours.

**Blocking: no deduplication.** Runs that are, say, 5 minutes apart and each cover 4 hours overlap, so a check on `id` is mandatory.

**Blocking: one page only.** Continue until `has_more` is false. Under `order=asc`, sending `last_id` as `after_id` fetches the next page of newer activities.

Suggested replacement:

```text
query = activity_types[]=org_security_control_attestation_updated
      & created_at.gte={now - 4 hours}
      & order=asc
      & limit=5000
cursor = null
loop:
  if cursor is null:
    page = GET /v1/compliance/activities?{query}
  else:
    page = GET /v1/compliance/activities?{query}&after_id={cursor}
  for activity in page.data:
    if activity.id is not in stored_ids:
      store(activity)
      add activity.id to stored_ids
  if not page.has_more: break
  cursor = page.last_id
```

**Implementation notes.** `query` sits outside the loop on purpose. Compute `created_at.gte` at the start of the run, in UTC and URL-encoded, and repeat the same filters and `order` on every page request.

**Error handling.** When a request still fails after retries, end the run. The next run reads its entire window again. An outage longer than 4 hours is covered by the next daily re-read, a once-a-day run of this loop over 15 days.